Marisol builds a research helper for a small news desk. After Claude reads a web page for a reporter, her code pastes the page text into the next turn as ordinary prose, and nothing links that text to the call that fetched it. The beta Claude Messages API (`POST /v1/messages`) has a dedicated content block for this, `web_fetch_tool_result`, which a user message's `content` array accepts. Two fields besides `type` are required: `tool_use_id`, which identifies the tool call, and `content`. The fields `cache_control` and `caller` are optional.

The `content` field takes one of two shapes. A successful fetch is a `web_fetch_result`. A failed one is a `web_fetch_tool_result_error`, which carries an `error_code`. Marisol's code should check the inner `type` and handle both cases, because the outer block type is the same whether the page loaded or not.